Columns faked with tab characters on a PowerPoint slide will never line up properly and look unprofessional, according to Anthropic's guidance for pitch decks. A proper table object should therefore always be created, and `xml-reference.md` shows the XML patterns for implementing one. The rule appears under the heading "CRITICAL: Use Actual Table Objects" in `formatting-standards.md`, in the Pitch Agent's pitch-deck skill in anthropics/financial-services.